`quickdesign login` is the browser sign-in command of the QuickDesign command-line interface, published on npm as `@quickdesign/cli` and included as a community plugin in the now-deprecated anthropics/claude-plugins-community repository. Running it opens the default browser and waits until the QuickDesign web app returns a token. The command then writes its credentials to this file, with permissions set to 0600:

```
~/.config/quickdesign/auth.json  (0600)
```

Two tokens are stored there, an access token and a refresh token. With the refresh token on disk, later commands renew an expired session without prompting the user again.